**Q: I'm building dashboards for our self-hosted Claude Code setup and the metrics keep referring to a "pool". We never created a pool, only an environment. Did I miss a step?**

You missed nothing: the pool is your environment. Claude Code self-hosted environments (public beta on Team and Enterprise plans, off by default) use two spellings for one thing. The named group of runners you created in claude.ai settings is called an environment there, while API fields, token claims, and metric names call it `pool`. The environment ID shows up in those places as `pool_id`.

Flags are a separate matter, because the `pool` flag names are deprecated.